**Q: I'm on an older Claude Code build, and `/ship` on Azure DevOps told me `Claude Code's sandbox would stop the watch`. What triggers that, and how do I get past it?**

That message belongs to Claude Code versions before v2.1.352, on GitLab, Bitbucket, or Azure DevOps. A watch is Claude's ongoing work on the pull request or merge request from your session. One situation that triggers the message is having the sandbox on while the session isn't in auto mode.

If your session isn't in auto mode, switch to auto mode and run `/ship` again. If you're already in auto mode, push the branch yourself, and follow its checks and comments on your host.